When an organization encrypts with customer-managed keys, four kinds of Bundle content are restricted in the Claude Tag API, which is in beta for Claude Enterprise organizations only. Repositories and plugins can't be added, and credentials and domain entries can't be added or updated. A refused request gets status `400` with either "this API stores no {credential or domain} for an organization that uses customer-managed encryption keys" or "{field}: entries cannot be added through this API for an organization that uses customer-managed encryption keys", where braces mark variable text. The code is `cmek_operation_unsupported`, and questions about permitted changes go to the Anthropic account team.